Are some expected answers oddly short? Do all rows match the schema, and how many lack a field? Questions like these about a Claude API eval's cases are answered by measurement over the full set. A developer computes prompt-length and expected-answer-length distributions, schema validity with missing-field counts, label or category balance, and the exact- and near-duplicate rate, and also lists obviously malformed rows. Those five outputs are what the tier 1 audit script, the first stage of a case-set audit, reports.